**Wi-Fi blip, stream reconnects, status is `running`. So nothing needs my answer yet, correct?**

Not necessarily. With async tools in Claude Managed Agents, a call can wait on you while the session is `running`, so the latest idle might not list it. A stream sends only new events, so read the earlier ones from the history, and keep a set of handled event IDs so that no call starts twice. In Python, where `handle` is your own event handler:

```python
with client.beta.sessions.events.stream(session.id) as stream:
    history = [e for e in client.beta.sessions.events.list(session.id) if e.processed_at]
    for event in itertools.chain(history, stream):
        if event.id not in seen:
            seen.add(event.id)
            handle(event)
```

Skip calls that already have a result. An in-memory `seen` set doesn't survive a process restart.